Already using zero data retention (ZDR) was a reason to run a check before adopting Anthropic's new Opus model, according to the announcement of December 21, 2026. The same advice went to anyone on a cloud platform. What they had to confirm was that they satisfied the model's retention rule, which calls for 30-day retention unless the organization is eligible to use that model with ZDR. This is the data retention requirement of Claude Opus 5.6 (`claude-opus-5-6`).